**Common findings under IP**

The IP (intellectual property) category of the Eight-Category Launch Review Framework, part of Anthropic's product-legal plugin in anthropics/claude-for-legal, names three issues that commonly come up:

- A new dependency carries a copyleft license.
- The provenance of training data is unclear.
- User-generated content exists without a notice-and-takedown process.

For the third, the framework adds an instruction to research the applicable safe-harbor regime.